The interview guide structure reference (`interview-guide-structure.md`) belongs to the job-post-builder skill in Anthropic's small-business plugin, which lives in the GitHub repository anthropics/knowledge-work-plugins. It explains how to build an interview guide and the scoring rubric that goes with it. According to this reference, a good guide does three things: it reduces bias, it improves consistency, and it makes debrief conversations sharper, because every interviewer evaluated the same things in the same way.